Getting back only 7 days from a longer query to the Claude Admin API's legacy `usage_report/messages` or `cost_report` is normal: these reports page by bucket. A default page holds 7 daily, 24 hourly or 60 one-minute buckets, and can be raised to 31, 168 or 1,440 respectively through `limit`. Keep requesting `next_page` until `has_more` is no longer true. Those page fetches may run quickly, whereas a recurring poll belongs at roughly one call per minute.